**Q: If a customer has signed a contract with us, I figured `is-this-a-problem` would wave through putting their logo on our site. Wouldn't it?**

Not on the contract relationship alone. The `is-this-a-problem` skill, in the product-legal plugin of Anthropic's anthropics/claude-for-legal repository, lists "Can we use customer logos on the site?" among its traps, the questions that look fine but have a twist. According to the skill, logo use is a separate permission from the contract relationship. It has Claude flag the request as potentially implicating publicity or endorsement rules and the customer's own contract terms. Before answering, Claude is to put the catch question to the asker: "What does the contract say about publicity? Do we have written permission?"